# Retrospective: the connector review that our own change canceled

This write-up follows a fictional team that runs a scheduling product and lists a connector in Claude. The team was rolling out sign-up from your connector, a beta feature in which Claude shows a **Continue with Claude** dialog box to people who add the connector. The dialog box stays off for a listing until the team asks Anthropic to turn it on.

## What happened

The team tested the connector from its test page on claude.ai, then requested the connector's review in the Claude Console. While that request was open, an engineer changed the OAuth app that the live server uses. That change started a review of the app. The next person to look under **Connectors** on the app's **Settings** tab saw the connector at **Test link only**, with no open request.

## Cause

An open connector review request is canceled when a change to the OAuth app starts a review of the app. The connectors it covered return to **Test link only** or **Not approved**, so either status can follow this kind of cancellation. The team first suspected its repeated clicks on **Test again**, but testing starts no review.

## Recovery

1. The team let the app's review run to its end.
2. A person with both required roles, Admin in the Console organization and a role that manages the listing in the claude.ai organization, requested the connector review again.

## Follow-up action

The team added one line to its change template: "Is a connector review request open? If this app change starts a review, that request is canceled, and someone must request it again after the app's review ends."